**Do prompting skills carry over to non-English work with Claude?**

*I've put a lot of effort into prompt engineering for English tasks. For Bengali, do I need to learn an entirely separate discipline?*

Your existing skills apply. General prompt engineering techniques for Claude also improve the quality of multilingual output, so keep using them for Bengali.

Add three language-specific habits on top. First, state the input and output languages explicitly, which improves reliability even though Claude can detect the target language automatically. For better fluency, you can ask for "idiomatic speech as if it were a native speaker." Second, submit text in its native script rather than in transliteration. Third, account for cultural and regional context, because effective communication often takes more than pure translation.